Precedence among Claude API credentials starts with whatever the code hands straight to the Claude SDK, which comes ahead of the environment variable that holds an API key. When that variable is set, neither the SDK nor the `ant` CLI searches for a CLI sign-in or Workload Identity Federation. A leftover value can therefore keep code on an old key after a switch to short-lived tokens. The variable is `ANTHROPIC_API_KEY`.